**Confining agents and checking their work in pr-review-crew**

Anthropic's pr-review-crew quickstart splits the job of confining its review agents from the job of testing what they produce. Running each proof of a bug, each fix, and then all of the fixes together is done by the crew's own code, which is found in `checks.py`. Confinement covers a jail that every command goes into, a hook on every tool call and limits for each step, and that code is in `sandbox.py`.